**Adding a staging AWS account to Claude API Workload Identity Federation**

A team already authenticates its production workloads to the Claude API by exchanging tokens from the AWS STS `GetWebIdentityToken` API. Staging lives in a different AWS account. The STS issuer URL is unique to each account, so the production value does not describe staging, and the team registers the staging account's own URL.

With outbound web identity federation enabled in staging, an engineer reads the URL from **Get Token Issuer URL** on the **IAM > Account settings** page. Running this Python (boto3) command with staging credentials also retrieves it:

```bash
python3 -c "import boto3; print(boto3.client('iam').get_outbound_web_identity_federation_info())"
```

In the Claude Console, the engineer opens `platform.claude.com/keys/workload-identity`, the Workload identity page, clicks **Connect workload**, and chooses the **AWS** tile. That wizard handles issuer registration, the service account, and the federation rule.

The issuer takes the copied URL and uses discovery mode, since the URL exposes a public JWKS endpoint:

```json
{
  "name": "aws-sts",
  "issuer_url": "https://<uuid>.tokens.sts.global.api.aws",
  "jwks": { "type": "discovery" }
}
```

The federation rule, which maps matching tokens to a service account, follows this shape:

```json
{
  "name": "staging-inference",
  "issuer_id": "fdis_...",
  "match": {
    "subject_prefix": "arn:aws:iam::210987654321:role/inference-worker",
    "audience": "https://api.anthropic.com"
  },
  "target": { "type": "service_account", "service_account_id": "svac_..." },
  "workspace_id": "wrkspc_...",
  "oauth_scope": "workspace:developer",
  "token_lifetime_seconds": 600
}
```

Here `issuer_id` refers to the staging issuer and `target` names the service account. The last three fields give the workspace ID, the `workspace:developer` scope, and a token lifetime of 600 seconds.